The `type` field on each content block tells Messages API code what the block holds, such as `text` or `thinking`. Code for Claude Sonnet 5.6 must check it, because any response from that model can start with `thinking` blocks. Reading `content[0].text` breaks when one comes first. In the Python SDK, this loop over a `response` from `client.messages.create` prints only the text blocks:

```python
for block in response.content:
    if block.type == "text":
        print(block.text)
```